**Q: We never configured `inferenceGatewayAutoModeServerChecks`, so provider review is off, right? And if we set it to off, it stays off?**

Neither assumption holds. That key controls **Server-side Auto mode checks** in Claude Desktop on an LLM gateway, and leaving it unset means the setting is on, so your sessions already ask the model provider to review Auto mode actions. Turning it off also has a limit: once Claude Code's built-in safety check ends for all organizations on February 16, 2027, Claude Desktop 19.9903.1 or later requests the provider's review even when the setting is off.